After an email thread has been logged to a deal, the user is told five things: which deal received the activity, the wording of the logged summary, the timestamp, the fact that no contact was created, and, at the end, a reference to the deal in HubSpot. In the invented sample, that closing reference is `[HubSpot: Acme Q2 Expansion]`. This message is step 6, the report, in the happy-path log-email example of crm-autopilot, a skill in Anthropic's small-business plugin.